**Q: So at the end, the idea-generation skill just hands me its one best stock pick, yes?**

It does not narrow things to a single pick. The final output of the idea-generation skill in Anthropic's anthropics/financial-services repository has four parts. The first is a shortlist of 5-10 ideas, with one-page summaries. The second is documentation of the screening criteria and methodology. The third is a comparison table across all the ideas, and the fourth is a prioritized list showing which ideas to research first. That ranking orders further research. The repository states that its agents do not make investment recommendations and that every output is staged for human sign-off.